**Humach: a customer experience company adopts Claude**

Humach is a provider of customer experience (CX) solutions that has worked in the field for over 35 years. Its name stands for "humans + machines." The company uses Claude in Amazon Bedrock to power AI-assisted agents and digital workers, which handle customer interactions across multiple channels.

The project began as an effort to modernize. Bruce Sharpe, Humach's Chief Product Officer, saw two changes that the company's CX operations needed: real-time insights into customer interactions and an enhanced digital agent layer. The goal behind both was to manage repetitive requests and to empower customer self-service.

Humach also had aims for its staff. It wanted human agents to take on more complex customer interactions, and it expected this shift to bring higher job satisfaction, longer agent tenure and a better customer experience. The Claude customer case study on Humach adds that, in a time of global service shortages, effective self-service was key to preventing undesirable call experiences and customer dissatisfaction.

For the implementation, Humach partnered with Innovative Solutions, an Amazon Web Services (AWS) Premier Tier Services partner that specializes in AWS AI and machine learning services. Its CTO, Travis Rehl, led the implementation of large language model (LLM) technology from Amazon Bedrock, which gave access to various LLMs, Claude among them.

The two companies then developed a Custom Language Model (CLM) framework for Humach-specific and customer-specific interactions. Powered by Claude in Amazon Bedrock, this solution integrates AI functions into mAI Pilot, Humach's platform.